A grant-writing service finds that its agent's drafts often miss a required budget table or skip a section. The developer's workaround is a loop: read the draft, send back a complaint and repeat until the checklist is satisfied.

Outcomes in Claude Managed Agents build that checking into the session. An outcome is a target result for a session, paired with a rubric. A separate grader uses the rubric to check the agent's work until the target is met.

For the grant service, the target is a finished proposal, and the rubric holds the checklist, with items such as a budget table and every required section. The check comes from the grader, which is separate from the agent doing the writing. It continues until the draft meets the target, taking over the developer's read-and-complain cycle.